**Q: What's the exact call sequence for getting a product photo into a Canva autofill image field? I've been passing the ID from the upload and getting a landscape.**

You may be passing the upload's `job_id`. The canva-creator skill in Anthropic's small-business plugin lists that as a known mistake: the design renders a placeholder landscape instead of the photo. The skill's pattern is:

```
POST /v1/asset-uploads
GET /v1/asset-uploads/{job_id}
POST /autofills
```

Upload the photo with the first call. Poll the second until `status == "success"`, then extract `asset.id` from the response. That exact ID is what goes into the autofill image field. Before making the `POST /autofills` call, the skill has Claude verify that every image field has a confirmed `asset.id`.